Before his team adopts a helper tool for their mobile meetings project, an engineering manager asks how much of Zoom's iOS material its authors actually gathered. He would like a number instead of a vague assurance.

The Zoom plugin, a partner-built Claude plugin in the anthropics/knowledge-work-plugins repository on GitHub, gives one. Its iOS Reference Map for the Zoom Meeting SDK includes a crawl coverage snapshot, a count of the pages captured from Zoom's sites. The snapshot records `55` docs pages and `643` API reference pages.

The same map names its sources: the docs at https://developers.zoom.us/docs/meeting-sdk/ios/ and the API reference at https://marketplacefront.zoom.us/sdk/meeting/ios/annotated.html. The manager can tell his team that the API reference accounts for most of what was captured, 643 pages against 55 from the docs, and that these counts describe a snapshot.